# Worked Example: Repairing Call Analytics After Moving to `call_history`

Suppose a team switches its Zoom Phone reporting from `call_logs` to `call_history`. Afterward some fields are missing and the analytics pipeline breaks. Both complaints are listed as common in the phone reference of the Zoom plugin, a partner-built Claude plugin in the anthropics/knowledge-work-plugins repository. The team applies that reference's advice.

**Reframing the change.** The move is a schema migration and not a drop-in endpoint swap. The team builds a mapping layer from legacy fields to the current call history and call element fields, and it updates the downstream reports that assumed fields which have been removed.

**Keeping identifiers.** During the transition the team persists both legacy and new IDs so that records can be reconciled. It takes stock of which correlation IDs it has among the four that the reference says to ask about: `call_id`, `call_history_uuid`, `call_element_id` and the recording ID.

**Linking records.** One report joins recordings, call path/history and webhook events. Since the reference warns against relying on a single identifier across all endpoints, the team stores every call identifier emitted at each lifecycle phase and builds a correlation table, keyed by its own internal interaction ID.

**Checking completeness.** A call list endpoint seems to return too few records. The team changes its fetch loop to iterate `next_page_token` until it is exhausted, holds the query filters stable from one page request to the next, and adds deduplication and page-audit logging to detect loops or repeated pages.